**Workspace-limited `AllowAnthropicCMEKCrypto` is a substitution**

The workspace-limited `AllowAnthropicCMEKCrypto` statement substitutes for the statement already carrying that `Sid` in the AWS KMS key policy used for Anthropic CMEK (customer-managed encryption key).

```json
"Sid": "AllowAnthropicCMEKCrypto"
```

Its new text names the organization ID and the compartment IDs of the permitted workspaces. One exception applies: for a key that already protects data, the swap is incomplete by itself, and the policy requires one more statement.